**Q: We route Claude Code through our own LLM gateway. Can Claude Code send the gateway any extra information about each request?**

Yes. Claude Code 2.1.273 added five request headers meant for LLM gateways:

- `x-claude-code-request-class`
- `x-claude-code-agent-type`
- `x-claude-code-prev-tool-durations`
- `x-claude-code-compaction`
- `x-claude-code-context-compacted`

These headers are opt-in, so upgrading to 2.1.273 does not by itself cause your gateway to receive them. To have Claude Code, Anthropic's agentic coding tool, attach them to its requests, set this variable:

```bash
CLAUDE_CODE_GATEWAY_HINT_HEADERS=1
```

The changelog names that one variable as the way to opt in to the whole set of five.